**Decision guide: fix it, wait, or ask the owner?**

The canva-creator skill in Anthropic's small-business plugin (repository anthropics/knowledge-work-plugins) gives Claude a Canva Connect API reference covering five error codes. They are `RATE_LIMIT_EXCEEDED`, `JOB_FAILED`, `PERMISSION_DENIED`, `DESIGN_NOT_FOUND` and `AUTOFILL_FIELD_NOT_FOUND`. The questions below sort four of them by the next step that the skill prescribes.

**Is the code `DESIGN_NOT_FOUND`?** The design ID in the request is wrong. Claude re-lists the designs and confirms which ID is correct.

**Is the code `JOB_FAILED`?** An asynchronous job, meaning an operation that Claude starts and then polls for a result, ended in failure. The next step is to read `job.error.message`. A commonly responsible cause, according to the reference, is an asset that is oversized.

**Is the code `PERMISSION_DENIED`?** This one involves the user. The connection lacks a scope (an OAuth 2.0 permission such as `design:content:write`), or the account's tier is wrong. Canva's tiers in the reference are Free, Pro, Teams and Enterprise. Claude checks the tier and asks the user to reconnect Canva with the right scopes.

**Is the code `RATE_LIMIT_EXCEEDED`?** There have been too many requests, and the response depends on the count within the session.

- On the first occurrence, Claude pauses for 60 seconds and makes a single retry.
- On the second, Claude halts and asks the business owner to choose among three options: dropping to 1 candidate design per remaining row, pausing and resuming in 60 minutes, or stopping and moving to captions with what has already been generated.